**My Claude SDK traces show each request but nothing inside it. Do I need more instrumentation code to see web search or individual model runs?**

No code changes are needed. SDK spans end at the network boundary, while model runs, server tools, context compactions and Managed Agents turns happen inside the Claude API. The API exports its own spans for that work to a telemetry destination: an OTLP/HTTP endpoint plus headers that you register in your organization through the Console. You can have up to 10 destinations, each scoped to all workspaces or only some. A destination covers every client in the organization, including ones that don't use an SDK. API spans are in beta and available on the Claude API only, not on Amazon Bedrock, Google Vertex AI or Microsoft Foundry.